Typing @ in a chat can bring up files from a member's own Google Drive and Box in Claude Desktop on 3P (third-party), from version 20.12914.0. The services must appear in `managedMcpServers` at Google's or Box's address, although Google Drive qualifies as well behind the organization's gateway or on a server of that name. Text entered after the @ reaches those services before the message is sent. The feature stays off until an administrator gives the value `true` to `mcpFileMentionsEnabled`, the boolean labeled "Let members add files with @".